**Loud failures and quiet ones in a self-hosted Claude Managed Agents upgrade**

Preparation mistakes surface in different ways. Some stop the server at startup, while others let it run and cause harm later.

**The server doesn't start (any starting release)**

- A database password is misplaced. It may follow the username in a URL, fill the `password` key, or come from `PGPASSWORD`, and `password=` may not sit inside another value.
- A `key=value` string has a further key after `password` or `sslpassword` and the password lacks single quotes. Quotes and backslashes within it need a backslash escape.
- TLS is requested with `ssl`. The parameter to use is `sslmode`.
- `channel_binding=require` is present although the login relies on a token or anything else that isn't a SCRAM password. Remove it.

**The migration or server fails (from 0.17.0 or earlier)**

- `store.control_database_url` or `store.listen_database_url` leads to a different database than `store.database_url`. Aim them at the same one.

**Trouble appears while running**

- Release 0.20.0 behind PgBouncer in transaction mode, Azure's built-in PgBouncer included, needs version 1.26 or later, or agents' sessions can end permanently. The old release can stall behind those same versions. Exit transaction mode ahead of the upgrade, during low traffic, because requests can fail as you switch.

**Nothing reports the problem**

- If your own authorization service (a policy engine) replaces the built-in roles, 0.20.0 renames some actions and splits others into narrower ones. A deny rule for an old name doesn't cover the new name, so access can widen silently. Update the service's rules before upgrading the servers.